**One nightly job needs a different tool list from the rest of our Managed Agents sessions. Must I clone the agent for it? (PHP)**

No clone is needed. When you call `$client->beta->sessions->create` for that job, give `agent` in its `agent_with_overrides` form. That form lets a session substitute its own `tools`, and likewise its own `model` or `system` prompt, for the values defined on the agent object.

The override is scoped to the one session that carries it. Your other sessions keep using the agent's own settings, and tomorrow night's session must pass the override again if it wants the same change. The form also still builds on a real agent, so one must already exist before the session starts.